**Long creative sessions with no tools involved**

Sofia is building a companion app in which novelists brainstorm plots with Claude and then revise chapters over many rounds of feedback. The app uses the Anthropic Python SDK with no tools, and she wonders how to keep such sessions from piling up context.

Manual chat-loop compaction fits. Her code tracks tokens, asks Claude for a summary when a threshold is passed, and replaces the message list with it. The Claude Cookbook (November 2025) recommended this pattern for extended brainstorming sessions, learning conversations spanning dozens of exchanges, iterative refinement of drafts, designs or solutions, and any multi-turn chat application.

It gives Sofia full control over when and how compaction happens in a setting where the SDK's automatic `tool_runner` compaction isn't available. One exception applies: compaction should be avoided when each step critically depends on exact details from all previous steps.